# Prompt Review: Asking Claude for Financial Services for a Research Report

A junior associate with access to Claude for Financial Services Skills (research preview, granted from a waitlist) submitted this prompt for review:

```
Write a research report on Company XYZ.
```

**Comment 1: the request fits two Skills.** Initiating coverage research is for new coverage. It reviews the business model, competitive positioning and financial performance, then produces an initiation report with recommendation and price target, a financial model with projections and valuation analysis, and an executive summary presentation for the investment committee. Earnings Analysis is for quarterly results at a company already under coverage. It generates a fast-turnaround document of 8-12 pages (3,000-5,000 words) with summary tables and charts, centered on beat/miss analysis, key metrics, updated estimates and a revised thesis.

**Comment 2: the suggested data differs.** Both Skills list Aiera transcripts and FactSet/CapIQ/Daloopa fundamentals. Initiation adds SEC filings (EDGAR) and web search on key company developments. Earnings Analysis adds investor presentations from Daloopa and Aiera.

**Comment 3: name the skill and spell out the output.** This comps prompt shows the pattern:

```
Build a comps analysis for [company] with five public peers. Include valuation multiples and operating metrics for each peer, and a short write-up of the peer selection rationale. Please use the comps analysis skill.
```

It fixes the peer count, lists the contents and identifies the skill.

**Suggested rewrite.** The team already covers Company XYZ, so the earnings Skill applies:

```
Create an earnings update for Company XYZ's latest quarter. Include beat/miss analysis, key metrics, updated estimates and a revised thesis, with summary tables and charts. Please use the earnings analysis skill.
```